**I was signed in to the wrong Anthropic organization when I linked our Azure subscription. Can I unlink it and start over, or move it across?**

Neither is something you can do yourself in Anthropic's Verification Portal. To unlink a linked cloud account or move it to another Anthropic organization, contact your Anthropic account team or Anthropic support. The same rule covers AWS accounts and Google Cloud projects.

Removing the verification access you granted, such as the Reader role on the Azure subscription, won't work around this, because the account stays linked. Before any future link, check the current organization's name at the bottom of the portal's sidebar, and click it if you need to select another.